**Q: First time writing a SKILL.md. As I understand it, there's a bit of YAML on top and Markdown underneath, and the Markdown isn't read until the skill is actually used. Have I got that?**

A: You have. The skill-creator skill in Anthropic's financial-services repository says every SKILL.md has two required parts. The first is YAML frontmatter, the metadata at the top of the file, in which the `name` and `description` fields are both required. The second is a Markdown body containing instructions and guidance for using the skill. That body is loaded only after the skill triggers, if at all, so it is never loaded when the skill doesn't trigger.